A developer searching `ClaudeLanguageModel` or `LanguageModelSession` for a way to place cache breakpoints, or to change a cache entry's time to live (TTL), will find no such option. Apple's Foundation Models provider protocol cannot express those settings. The absence of controls does not mean caching is off: the Swift package behind this integration, Claude for Foundation Models (beta), applies prompt caching automatically while leaving both TTL and breakpoint placement outside the app's control.